**Scripts that the agent ends: effect on shell commands**

Ending a script reaches beyond the script itself in a Claude Managed Agents cloud environment with async tools (beta). The server also ends the script's running command, along with the background processes that this command started. No cleanup is possible for the command, so locks or partly written files can remain. All of this applies equally when the server ends a script at the memory limit that a thread's open scripts share.